**Q: Listing memories on Amazon Bedrock with `view=full`. Why do I never get more than 20 per page?**

Twenty is the cap for that view. On the Claude API's beta memory endpoints on Amazon Bedrock, the `view` query parameter chooses whether each `memory` or `memory_version` in a response includes its `content`. When a list operation uses `view=full`, it returns at most 20 items per page.

List operations default to `basic`, so the `full` view applies only when you ask for it. Under `basic`, a memory's `content` is `null`, but `content_size_bytes` and `content_sha256` are still set. If you are listing only to spot which memories changed, those two fields are enough and you don't need `full`. If you do need the text of every memory in a larger store, plan on reading multiple pages.